A freelance developer, Yusuf, has a 20-minute gap before a client call. Yesterday he finished an introductory lesson on sampling in the Model Context Protocol (MCP), and he wonders whether the follow-up will fit into the time he has.

It should. "Sampling walkthrough" in the Claude Academy course "Model Context Protocol: Advanced Topics" takes about 15 minutes. It is lesson 2 of the course's 11 lessons and belongs to the "Core MCP features" section. The lesson before it is "Sampling", and the one after it is "Log and progress notifications".

Yusuf can open the lesson directly at this address:

https://academy.claude.com/courses/model-context-protocol-advanced-topics/sampling-walkthrough

After his call, the "Next lesson" link on that page takes him on to "Log and progress notifications".